**A weekend project that reached client pitches**

Sharpening current clients' retail execution strategy was the aim of a pilot involving a prototype that also appeared in client pitches. The prototype, a dynamic store-routing model, started as a weekend project by a super-user on a retail merchandising team, who built it in Claude Code. At the time of Anthropic's case study, the employer, Advantage Solutions, was converting it into a deployable solution.